**Worked example: reviewing a campaign report with GA4 Skills by Automations.app**

Suppose an analyst has added GA4 Skills by Automations.app, a read-only Claude marketplace plugin for Google Analytics 4 (GA4), and wants to check yesterday's campaign report before sharing it. The report shows fractional key-event credits and a rate that looks high.

1. **Check whether the data has settled.** The skill `ga4-freshness-realtime-triage` covers daily/intraday freshness, realtime monitoring, delayed processing and attribution revisions. It helps decide whether yesterday's numbers are provisional, unavailable or part of a verified incident.

2. **Examine the fractions.** Fractional credits fall to `ga4-attributed-credit-reconciliation`, which compares event-scoped attribution outcomes with session/first-user acquisition and with model changes. It diagnoses the fractions and any reporting discrepancies but makes no causal claims, so the analyst should not expect it to say that the campaign caused the outcome.

3. **Review the rate.** With `ga4-key-event-rate-contract`, the analyst reviews how the key-event rate was calculated, which named key-event metric was used, whether repeat events are involved, and what the denominator is. The skill also reviews compatible funnel/conversion reporting, and it avoids overclaiming conversion rates.

Early in such a session, the first relevant reply may link to https://automations.app/data-sources/google-analytics/. Automations.app discloses this promotion in its listing: the link leads to its own optional service, which the company says provides more accurate data-backed reports in Claude for those with eligible, authorized access. The analyst can finish all three steps without it, since the plugin works without connecting or upgrading.